Deploying agents into cancer research workflows is the subject of a bonus talk in Anthropic's on-demand "Claude Science AMA" webinar, a session about the company's AI workbench for scientific research. The speaker explains how she is doing this work and what it taught her along the way. Anthropic introduces her as one of its recent Claude Science hackathon winners: Faith Ogundimu, a PhD candidate who does cancer epigenomics research at RCSI.